**I just want to tell the TRES team that something worked great. Does the feedback skill handle praise, or loose comments that aren't bugs?**

Yes, both. The `tres-request-skill-update` skill in the TRES Finance plugin for Claude Code has follow-up questions for each case. With positive feedback, Claude asks what specifically worked well, whether anything surprised you in a good way, whether there was a particular workflow or use case where it really shined, and whether you would change anything to make it even better.

General feedback is the catch-all category for things like workflow friction, confusion, documentation or onboarding. There Claude asks which part of the experience you are reacting to, whether anything was confusing or unclear, and what would have made it better.